A furniture retailer's support bot needs to tell Claude when a shopper's order has been escalated. The developer appends the notice the moment the event fires, often directly after Claude's latest reply, and those requests return 400 errors.

On Claude API models that accept system messages, a mid-conversation `role: "system"` message has placement rules, and a request that breaks them gets a 400 error. The message goes after the newest user message. A user message that contains tool results counts as well. When Claude's turn is the last one, the system message has to wait until the next user message is in place.

So the bot should hold the notice and add it after the shopper's next message:

```json
[
  { "role": "user", "content": "Any news on my sofa?" },
  { "role": "system", "content": "This order is now escalated." }
]
```